An internal auditor reviewing a hospital clinic's charts finds a blood panel billed as many separate tests, an X-ray line with no detail, and a breathing test nobody knew how to classify. He wants consistent rules for all three.

Anthropic's procedure-coding skill, in the anthropics/healthcare repository, has a category for each. Under laboratory and pathology, each ordered test with a result in the note is listed, and panels such as CBC, BMP and CMP bill as the panel code, not as their components. Under imaging, each study is recorded by modality and body part, along with the view or contrast detail that was documented. Medicine services take in vaccinations administered, infusions, therapeutic injections, ECGs, pulmonary function and physical therapy.

By those rules the panel collapses to one code, the X-ray needs its body part and documented views, and the breathing test belongs with pulmonary function under medicine services.